"Welcome & approaches to teaching AI Fluency" is Lesson 1 of Claude Academy's course on teaching AI Fluency, and it takes 30 minutes. The lesson is written for educators who have already been working with the AI Fluency Framework and are now ready to teach it to others. It covers the structure of the course and introduces four approaches for teaching the Framework: linear, non-linear, focused and two-loops.